A civil engineering consultancy has a report-drafting tool that calls Claude directly and gets declined requests rerun on a second model. Now it is prototyping a site-survey agent on Managed Agents, and the developer looks for the same switch.

No such switch exists there. The drafting tool uses server-side fallback, which is offered only on the Messages API. A refused turn in Managed Agents has to be handled another way, so the agent needs its own plan for refusals.

For the drafting tool, the platform matters too. Server-side fallback is in beta on the Claude API and in beta on Claude Models on Google Cloud (Anthropic managed). Each request carries the `fallbacks` field and the `server-side-fallback-2026-07-01` beta. If the consultancy moves the tool to a platform outside those two, client-side fallback, where the SDK does the retry, is the option to use.